A team that registers a KMS key with its Claude organization doesn't have to rewrite the example request body when it switches platforms. The URL changes, and so do the credentials: an Anthropic API key as a Bearer token on `api.anthropic.com`, SigV4 signing plus an `anthropic-workspace-id` header on Claude Platform on AWS, and a Google access token on Google Cloud (Anthropic managed). The sample payload, with its `provider_config` and `user_profile_id`, stays the same in all three curl examples. The operation being called in each case is the Claude API's beta Create External Key endpoint, `POST /v1/organizations/external_keys`.